Every thirty seconds, Chloé Martin's editor plugin re-fetches the tool list from a Model Context Protocol (MCP) server in case something changed. She would rather be told when a tool is added or a resource is updated.

On Streamable HTTP in MCP revision 2026-07-28, the client sends a `subscriptions/listen` request. The server's response is a Server-Sent Events (SSE) stream that stays open and delivers the change notifications the client opted in to, such as `notifications/tools/list_changed` or `notifications/resources/updated`. Chloé can drop the timer and refresh when one arrives.

Her progress bar needs a different stream. Request-scoped notifications like `notifications/progress` and `notifications/message` are not delivered on the listen stream. They flow only on the response stream of the request they relate to, so the plugin reads them from each call's own response.